**X11, Wayland and the Claude desktop app's global shortcut on Linux**

Native Wayland sessions and X11 sessions differ for one feature of the Claude desktop app on Linux, which is in beta. Under native Wayland the feature needs the GlobalShortcuts portal supplied by the desktop environment, whereas under X11 it functions without that portal. The feature in question is the Quick Entry global hotkey, and the Wayland condition counts among the current limits of the Linux beta.